# Worked example: Defender certificate indicators for Claude Desktop on Windows

An administrator named Priya manages Windows devices that run Claude Desktop on third-party (3P) under Defender ASR. She allows software with Microsoft Defender for Endpoint certificate indicators.

**Finding the helper.** Priya's main target is the agent helper, a signed binary that Claude Desktop launches when someone works in the Claude or Code tab and that runs chats, tasks, and Code sessions. It normally lives under the app's user-data directory. Her devices use the Windows offline installer, so on them the helper is inside the installed app package.

**Counting the indicators.** An indicator matches one certificate rather than the publisher name, so she needs one for each Anthropic certificate:

* `0D7581D2C51C59DF686C3000C70BF543F9F6C6CB`, issued October 2025
* `60C2D9C51F09822FFF4F194DE9EEDB67451292D1`, issued October 2026

**Collecting the certificates.** She exports them from the signature on the Claude Desktop installer and from the signature on the helper that her devices run. Each one is added only after its SHA-1 thumbprint matches one of the two values above.

**Handling the SSH programs.** After a later update, the security software blocks `claude-ssh-broker.exe`. It is one of three programs that SSH remote sessions use from the installed app's `resources` folder; the others are `claude-ssh-askpass.exe` and `claude-ssh-proxy.exe`. Software that matches publishers could trust `Anthropic, PBC`. Priya's setup matches certificates, so she exports the certificate from the programs' signatures and checks its thumbprint against the same list. She avoids path and file hash rules, because each update changes both.

**Planning for renewals.** Whenever Anthropic renews its signing certificate, she will add another indicator.